**Q: There's one typo in the doc Claude drafted. Do I really have to describe it in chat and wait for a rewrite?**

No. A Claude artifact (a standalone output such as a doc, deck or design) can be changed in three ways, and you can mix them:

- **Edit directly:** type into a doc, edit a slide, or drag and resize elements on a design canvas.
- **Comment for Claude:** leave a comment on the exact element, slide or passage, and Claude makes the change there. In a doc, @-mention Claude and it replies explaining what it changed and why.
- **Ask in the conversation:** Claude takes the next pass and shows every change.

Direct editing and commenting belong to the paid-plan design, deck and doc experiences, on desktop or web.